**Q: Our team has Snowflake and BigQuery in production, and I use DuckDB and Postgres for smaller jobs. My understanding is that the Altimate Code plugin can reach all four. Have I got that right?**

Yes, according to the Altimate Code listing in the Claude marketplace, all four are covered. The plugin delegates dbt and warehouse work to altimate-code, a specialized command-line (CLI) agent, and the listing says that this agent offers connectivity to seven systems: Snowflake, BigQuery, Redshift, Databricks, Postgres, MySQL and DuckDB. Your Snowflake, BigQuery, DuckDB and Postgres setups all appear among those seven, and the remaining three are Redshift, Databricks and MySQL. The listing presents this connectivity as part of the agent's 100+ purpose-built data tools.